**My project is scattered across several apps, some Claude chats, and a couple of websites. Do I need to run Claude Duet separately for each one?**

No, a single thread can cover it. Claude Duet, a proactive agent, can pick up on a change in one place and carry out the next step somewhere else. That reach spans your connected apps, your Claude chats and projects, and websites and services in a browser. You can follow all of that work from one thread, including after you've left your desk.

Two setup steps come first. Connect the apps where you actually work, and review which projects and sessions Claude Duet is able to access.